**How the observability agent looked up facebook/react's CI status**

To answer "What's the current CI status for facebook/react?", the Python agent in the Claude Cookbook's Observability Agent notebook of September 12, 2025 listed pull requests and commits, then read individual pull requests and fetched a commit. Each step in that recorded run was a call to the GitHub server connected over the Model Context Protocol (MCP). The listing steps were `mcp__github__list_pull_requests` and `mcp__github__list_commits`, and the detail steps were `mcp__github__pull_request_read` and `mcp__github__get_commit`.